# Design note: launch environment for a host that embeds Claude Code

**Context.** Our application embeds Claude Code, runs it with `-p`, supplies its own instructions, and sends requests through a proxy gateway. The launcher exports these variables:

```bash
export CLAUDE_CODE_DISABLE_CFC_PROMPT=1
export CLAUDE_CODE_DISABLE_CLAUDE_MDS=1
export CLAUDE_CODE_DISABLE_EXPLORE_PLAN_AGENTS=1
export CLAUDE_CODE_DISABLE_DEFERRED_TOOL_RESUME=1
export CLAUDE_CODE_DISABLE_EXPERIMENTAL_BETAS=1
```

**Browser.** We write our own browser guidance, which is the case `CLAUDE_CODE_DISABLE_CFC_PROMPT` is meant for (v2.1.257 or later). The Claude in Chrome browser tools remain, while the system prompt's Chrome section and the `/claude-in-chrome` bundled skill are omitted. The VS Code extension at v2.1.314 or later additionally leaves the Claude in Chrome instructions out of session messages.

**Memory.** With `CLAUDE_CODE_DISABLE_CLAUDE_MDS`, no CLAUDE.md memory file loads, whether user, project or auto memory.

**Subagents.** `CLAUDE_CODE_DISABLE_EXPLORE_PLAN_AGENTS` (v2.1.198 or later) disables only the built-in Explore and Plan subagents, and Claude explores with its search tools or the general-purpose subagent. We rejected `CLAUDE_AGENT_SDK_DISABLE_BUILTIN_AGENTS`, which removes every built-in subagent type in the Agent SDK or non-interactive mode, because we want the general-purpose subagent.

**Resuming.** `CLAUDE_CODE_DISABLE_DEFERRED_TOOL_RESUME` (v2.1.328 or later) makes a `-p` resume or continue skip a deferred tool call. The host must not assume the call is cancelled, since Claude can repeat it. A settings `env` block cannot carry this variable, which is why the launcher exports it.

**Gateway.** Our gateway returned `Extra inputs are not permitted`. That error, or `Unexpected value(s)` for the `anthropic-beta` header, calls for `CLAUDE_CODE_DISABLE_EXPERIMENTAL_BETAS`. It removes pre-release `anthropic-beta` headers, their paired body fields, and beta tool-schema fields such as `defer_loading` and `eager_input_streaming`. We accept losing MCP tool search as a result.